**What `idle` covers and what it leaves open**

`idle` tells you that the agent in a Claude Managed Agents (beta) session is waiting for input, such as a user message or a tool confirmation. It is also the starting status of any session created without `initial_events` (`initialEvents` in Java and PHP, `InitialEvents` in C# and Go). The status has a limit as a signal: a workflow run can still be open while the session is `idle`, so this value by itself does not show that the work is done.